**`CacheableResult` (TypeScript schema)**

`CacheableResult` is an interface introduced by the Model Context Protocol (MCP) proposal SEP-2549 (created 2026-04-09, Final). It is a standalone type that extends `Result` and owns both caching fields: `ttlMs`, the freshness duration in milliseconds, and `cacheScope`, which controls who may cache the response.

```typescript
export interface CacheableResult extends Result {
  ttlMs: number & { readonly minimum: 0 };
  cacheScope: "public" | "private";
}
```

This is the schema as accepted in the proposal; the current MCP specification is authoritative if it has since changed.